**Q: We run a deli with build-your-own sandwiches, meal bundles and cheese sold by weight. How do those map in Claude Commerce Agents?**

The backend guide in Anthropic's anthropics/commerce-agents repository lists all of these under things that are not variants, the records that hold one value per option of a family product. For built-to-order products, bundles and menu items with modifiers, the customer's choices travel as request attributes or in your own cart extension, and your backend prices them. Goods priced by measured weight need another approach, because quantity counts whole units. Sell the cheese as fixed packs instead, and those packs may themselves be variants.